During a hack week, a developer at an event-catering company prototyped a menu-planning agent with Managed Agents on the Claude API. It reads suppliers' seasonal produce pages. The company wants the production version on Microsoft Foundry, and the developer needs to know how page reading carries over.

The capability involved is the web fetch tool, which retrieves full webpages and PDF documents. On Microsoft Foundry, whether the deployment is hosted on Azure or on Anthropic, the Messages API is the only API listed for it. Managed Agents availability is listed for the Claude API, Claude Platform on AWS, and Claude Models on Google Cloud (Anthropic managed).

On Foundry, the developer adds a `web_fetch` tool to each Messages API request's `tools`:

```json
{"type": "web_fetch_20250910", "name": "web_fetch", "max_uses": 5}
```

This basic version works under both hosting options and is the only one that Azure-hosted deployments support.